A commercial litigator sues on contracts some weeks and defends them in others, though defense makes up more of her work. She wants to know how to answer a setup question about which side she represents. The litigation-legal plugin's `/cold-start-interview` skill (anthropics/claude-for-legal) records the answer under `## Side` in the practice profile, the CLAUDE.md file that the interview writes, using these values:

```
plaintiff | defense | both [default plaintiff/defense] | varies
```

The last two values differ. Answering "both" means her practice regularly includes each side, so she is asked for a default, plaintiff or defense, and individual skills ask per matter when it matters. Answering "varies" means there is no strong default and every matter gets asked. Since she leans toward defense, "both" with a defense default fits her practice.